**Q: When I say "what's on my plate" with the productivity plugin installed, Claude is supposed to summarize every section of my task file, isn't it?**

Not every section. For "what's on my plate" or "my tasks", the task-management skill in Anthropic's productivity plugin tells Claude to read `TASKS.md` and summarize two of its four sections: Active and Waiting On. The other two sections in the file's template, Someday and Done, are not named in that instruction. The skill adds one more step, which is to highlight anything overdue or urgent. `TASKS.md` is the shared Markdown task list in the current working directory, which both you and Claude can edit.